**Where the key goes when listing Claude Academy enrollments**

A request for Claude Academy enrollments has to present an Admin API key scoped to `read:academy`. The documented example for `GET /v1/organizations/academy/enrollments` sends it after the word `Bearer`, and it also sends the version value `2026-10-21`, which is optional:

```bash
-H "Authorization: Bearer $ANTHROPIC_API_KEY"
-H 'anthropic-version: 2026-10-21'
```

The first is the `Authorization` header and the second is `anthropic-version`. This Claude API call is limited to Claude Enterprise organizations. Claude Platform (Claude Console) organizations and organizations with HIPAA readiness enabled are left out.